Switching off most of Claude Code's prompts and safety checks partway through a session isn't possible if that session was launched without the option enabled. The decision is made at startup. Passing `--dangerously-skip-permissions` does it, as does the equivalent `claude --permission-mode bypassPermissions`, and so does setting `permissions.defaultMode` to `"bypassPermissions"`. Each enables `bypassPermissions` mode, which belongs only in isolated environments where Claude Code can't damage the host.